A public library's events assistant turns staff notes into calendar blurbs, and Rhys, who built it, sees no reason for it to have a command line. His first idea was to drop the whole bundle of built-in abilities, which would have removed the useful ones too.

In Claude Managed Agents (beta, `managed-agents-2026-04-01`), `bash` is one named tool within the built-in `agent_toolset_20260401` toolset, so it can be removed alone. Rhys creates the agent through `POST https://api.anthropic.com/v1/agents` with this object among the toolset entry's `configs`, the array of per-tool settings:

```json
{ "name": "bash", "enabled": false }
```

With `"enabled": true` in the entry's `default_config`, the tools he doesn't list stay on. The object affects `bash` only, so `web_fetch` and `web_search` each need their own `"enabled": false` item. Writing blurbs from supplied notes doesn't need the web, so he adds both.